Claude Sonnet 5.5 has the model ID `claude-sonnet-5-5`. A model ID is the string that tells Anthropic's Messages API which model should handle a request. Anthropic's changelog entry for Sonnet 5.5 pictures a Messages API call in Python with the model set to this value:

```
claude-sonnet-5-5
```

The version number in the ID is written with a hyphen, as `5-5`, while the product name uses a period, as 5.5.